**Will waiting clear a 409 from the Compliance API?**

*I treat 409 like a lock that frees up eventually, so my Claude Compliance API client sleeps and tries again. It keeps failing.*

The Compliance API lists 409 Conflict as not retryable as is. It means that your request conflicts with the current state of the resource, and the conflict has to be resolved before another attempt makes sense. Detaching child resources is one example of such a resolution.

The order is to read the error, resolve the conflict, and then retry. Timed retries suit other statuses: 429, after the `retry-after` delay, and generally 502, 503, 504 and 529, with exponential backoff.